The staleness rules in the `ONCALL.md` of the On-Call Kit's fictional web-shop example, along with its `lessons.md`, record this lesson: a healthy proxy proves only the path it measures. If an incident's specific symptom isn't something the checks would surface, hold off on flagging it stale and say why. Anthropic's example ties the lesson to INC-368, which was flagged stale on the evidence "checkouts flowing again, thread quiet a full day" and re-fired hours later when the processor's webhook delivery degraded while checkouts stayed healthy.